**What should my worker actually do, step by step, once the Compliance API "Captured content" 503 keeps repeating for an org that manages its own encryption key?**

Treat it as persistent on the local session messages endpoint, which serves transcripts of sessions run on users' machines:

1. Stop walking that organization's transcripts.
2. Check the customer-managed key's status in your key management service.
3. Carry on with other work. Transcripts in other linked organizations are unaffected, and so is session metadata everywhere, including in the affected organization.
4. On a later run, begin each session's walk again without `page`, because messages cursors expire 24 hours after the walk's first page.

Contact your Anthropic representative with the `request-id` header only if the error continues while the key is usable.